# Code review: metadata document for an MCP client

This change adds a Client ID Metadata Document, the JSON file whose HTTPS URL serves as a Model Context Protocol (MCP) client's identifier. The review checks it against MCP authorization, version 2026-07-28. The file will be served from `https://app.example.com/oauth/client-metadata.json`.

```json
{
  "client_id": "https://app.example.com",
  "redirect_uris": ["http://127.0.0.1:3000/callback"]
}
```

The client's authorization request currently sends `redirect_uri=http://localhost:3000/callback`.

**Blocking: `client_id` has no path.** The scheme is right, since "https" is mandatory both for the identifier and for hosting. The URL MUST also contain a path component, along the lines of `https://example.com/client.json`.

**Blocking: `client_id` differs from the document URL.** Keeping the two identical is a MUST for the client, and the authorization server MUST verify an exact match when it fetches the file.

**Blocking: `client_name` is missing.** Every document MUST carry at least `client_id`, `client_name` and `redirect_uris`. The authorization server MUST check that the document is valid JSON and that the required fields are present.

**Blocking: the redirect URI isn't listed.** Authorization servers MUST validate the redirect URI in an authorization request against the ones in the document. The request uses the `localhost` address, while the file lists only the `127.0.0.1` one.

**Non-blocking: client authentication.** The author asked whether `private_key_jwt` is required. It is a MAY. The client can adopt it for calls such as token endpoint requests, with the appropriate JWKS (JSON Web Key Set) configuration from Section 6.2 of the Client ID Metadata Document draft.

Suggested revision:

```json
{
  "client_id": "https://app.example.com/oauth/client-metadata.json",
  "client_name": "Example MCP Client",
  "redirect_uris": [
    "http://127.0.0.1:3000/callback",
    "http://localhost:3000/callback"
  ]
}
```